**My tools come from MCP servers through the MCP connector. Where do I put `defer_loading` so tool search loads them on demand?**

Put it on the `mcp_toolset` entry. In the Claude API, `defer_loading: true` marks a tool to load into context only when Claude discovers it through tool search. Ordinary tools carry that flag on their own definitions, but tools supplied by the MCP connector don't follow that pattern.

The `mcp_toolset` entry gives you two places for the setting. Use its `default_config` to set `defer_loading` once for the whole server. Use its `configs` to set it for a particular tool. So a server-wide choice belongs in `default_config`, and tool-by-tool choices belong in `configs`.